An enterprise architect is drawing a diagram of a new AI desktop tool for his agency. He has two blank boxes, one for where past chats are kept and one for where the model does its processing. His director has also asked whether the agency will wait longer than businesses for new features.

For Claude Code and Claude Cowork in Claude for Government Desktop, announced in public beta on July 7, 2026, the two boxes get different answers. Conversation history is stored locally on the agency-managed device. Inference, the step in which the model produces its responses, runs inside a FedRAMP High authorized environment. As for the director's question, Anthropic says that agencies get new capabilities on the same cadence as its commercial users. The desktop product is built on the same application that those commercial customers use.